`MEMORY.md` is the memory index in Claude Code, Anthropic's agentic coding tool that runs in the terminal. Version 2.1.83 changed how the index is truncated by adding a limit on size to the limit on length. With that release, the index truncates at 25KB as well as at 200 lines.